Before pointing a workload at the current Opus or Sonnet on Claude Platform, check three dependencies. Does it need fast mode? Claude Opus 5.6 and Claude Sonnet 5.6 have none unless Anthropic's documentation lists it. Does it count on 300K of batch output? Neither model offers that. Does it drive a computer through the older tool version? On every platform, Amazon Bedrock included, these models lack that tool, whose name is `computer_20251124`.